A conversation with tools continues until a reply arrives with no tool call left to answer. Rust code built on the beta Anthropic Rust SDK extends the history in a fixed order on each round: `params = params.add_message(reply).add_message(MessageParam::user(results))` adds Claude's reply first and the tool results second. It then resends to the Claude API with `reply = client.messages().create(&params).await?`. The final answer is read afterward with `reply.text()`. The condition that keeps the rounds going is `while reply.stop_reason == Some(StopReason::ToolUse)`.